While reviewing a colleague's pull request, Wen notices the final branch of a parser that sorts uploads to their media company's Claude projects by Microsoft Purview label. Anything the code hasn't seen before falls through to "no label". An earlier draft crashed on it.

Neither behavior fits the Compliance API. The parser consumes `purview_sensitivity_labels`, a field on the `claude_project_document_uploaded` activity returned by `GET /v1/compliance/activities`, which gives the sensitivity labels of the file that the document's text was extracted from. A consumer should treat a `type` that it does not recognize as an answer that is not known.

Mapping such a value to "no label" claims too much, because only `found` with an empty `labels` carries that meaning. Wen asks for a separate "unknown" bucket as the default branch, so an unfamiliar `type` is counted as neither labeled nor unlabeled.